**Adding a slower second sweep**

A semiconductor firm copies engineers' Claude Code transcripts into its own store with a frequent poll. The poll already looks a few minutes back, and the team asks how to be more thorough.

For Compliance API local sessions (sessions on users' machines, Claude Enterprise only), a periodic reconciliation pass over an older window is more thorough than widening the `updated_at.gte` overlap. It works because retrieving a session or its messages always reflects the latest retained call. A weekly job could list an earlier range:

```bash
curl --fail-with-body -sS -G \
  "https://api.anthropic.com/v1/compliance/apps/sessions/local" \
  -H "x-api-key: $ANTHROPIC_COMPLIANCE_ACCESS_KEY" \
  -H "anthropic-version: 2026-10-21" \
  --data-urlencode "created_at.gte=2026-07-01T00:00:00Z" \
  --data-urlencode "created_at.lt=2026-07-08T00:00:00Z"
```

The job follows `next_page` until it is `null`, fetches `/v1/compliance/apps/sessions/local/{session_id}/messages` for each session, and deduplicates messages on `id` so that only missing ones are added.